# Worked example: SEP-1850 as a model of the MCP SEP format

SEP-1850, titled PR-Based SEP Workflow, defines the file format for Model Context Protocol proposals (SEPs), and it also serves as an example of that format. It was created on 2025-11-20 and is Final, preserved as a historical record that omits later protocol changes.

**Type.** A SEP declares itself Standards Track, Informational or Process. SEP-1850 concerns how proposals are authored, reviewed and accepted, and its type is Process.

**The seven required sections,** with what SEP-1850 puts in each:

1. *Abstract* summarizes the move to markdown files in `seps/`.
2. *Motivation* lists the problems of the issue-based process, such as dispersed content and limited version control.
3. *Specification* sets the file location, author workflow, sponsor duties and review flow.
4. *Rationale* explains the choice of files, pull request numbers and labels.
5. *Backward Compatibility* covers proposals written under the older process.
6. *Security Implications* states that nothing new arises beyond the standard code review process for pull requests. The section is present even though its content is one sentence.
7. *Reference Implementation* points to pull request #1850.

**What the implementation did.** For this process proposal, the implementation consisted of instructions. Pull request #1850 placed the canonical SEP guidance in two repository files, `seps/README.md` and `docs/community/sep-guidelines.mdx`.

**Outcome.** The MCP Core Maintainers voted in a Discord poll and accepted the proposal unanimously, with 8 yes, 0 no and 0 absent.